**Signed in, but under the wrong organization**

A person who belongs to several Claude Console organizations may be signed in under one that lacks access while another already has it. Switching to the organization with access, after signing in to the Claude Console, is the step to take. If none of the person's organizations has access, the request goes to the Anthropic account team, which also handles access to the release archive download. This is how entry to self-hosted Claude Managed Agents works.